An accounting firm was an early adopter of a link between Claude and its internal time-tracking app. Now the stored address needs fixing, and the admin page shows nowhere to get the token that a colleague mentioned.

A page with no **Connect tokens** section marks a research preview MCP tunnel in claude.ai. Two other signs identify one: a **Beta** badge, or a **Beta token**. Any one of the three is enough.

For such a tunnel, the Claude Enterprise steps that correct a wrong domain or ID apply only on release 3.0.0 or later, so the developer checks the installed release before editing anything. On 3.0.0 or newer, the correction can go ahead. On an earlier release, the firm either follows the instructions for upgrading from research preview or contacts its Anthropic account team.